Mei builds internal tooling at a logistics company. Her report on Claude's Slack settings needs a column for the case where a value traces back to one particular channel, and she has to decide which field fills it and what format to expect.

The Anthropic Terraform provider's `anthropic_beta_claude_tag_slack_workspaces` data source gives each item a `sources` object, which names the settings level behind each setting. Under both `items.sources.guest_policy` and `items.sources.instructions`, the channel level is called `slack_channel`. It has one read-only string field, `slack_channel_id`, which is the channel's identifier and starts with `slch_`.

The full schema paths are `items.sources.guest_policy.slack_channel.slack_channel_id` and `items.sources.instructions.slack_channel.slack_channel_id`. Since `instructions` is a list of contributing levels, Mei's script looks at each element in turn. Her column should expect the `slch_` prefix, which differs from Slack's own channel identifiers such as `C0456EFGH`. The provider is in public beta, so breaking changes are possible.